**Security briefing: who gets access to a Claude CMEK key in AWS KMS**

Suppose a chat message arrives during setup with an IAM role ARN and a request to put it in the key policy. Do not use it. A customer-managed encryption key (CMEK) for Claude Platform or Claude Enterprise should trust only the role ARN that Anthropic publishes in its documentation, never one that comes by email or chat. The published role is `arn:aws:iam::915198916910:role/anthropic-cmek-client-us`.

The key policy, with `"Version": "2012-10-17"`, holds three Allow statements, all on `"Resource": "*"`:

| Sid | Principal | Actions |
|---|---|---|
| `AccountRootAdmin` | `arn:aws:iam::<AWS_ACCOUNT_ID>:root` | `kms:*` |
| `AllowAnthropicCMEKCrypto` | Anthropic's role | `kms:Encrypt`, `kms:Decrypt` (conditional) |
| `AllowAnthropicCMEKDescribe` | Anthropic's role | `kms:DescribeKey` |

Your own AWS account therefore keeps every KMS action, while Anthropic's role receives three. The encrypt and decrypt grant is tied to your organization by this condition:

```json
"Condition": {
  "StringEquals": {
    "kms:EncryptionContext:anthropic:org_uuid": ["<ORGANIZATION_UUID>"]
  }
}
```

`<ORGANIZATION_UUID>` stands for your Anthropic organization ID. Removing the condition is not a harmless simplification, because verification of the key in Claude fails without it.

People who watch CloudTrail should also know what normal activity looks like. Whenever Claude checks the key, four access-denied errors are logged. They are an expected part of the check and can be filtered out.